**Which parts of a `wag` credential are mutable? I need to rename one and also fix its `aud_tenant`.**

The rename is a normal update, but the tenant fix requires a replacement. On a workload authorization grant credential in Claude Managed Agents (beta), you can update `display_name` (`displayName` in Java and PHP, `DisplayName` in C# and Go) and `metadata`. Nothing inside `auth` can be changed, and `aud_tenant` lives there.

Do it in this order:

1. Write down the credential's current values.
2. Archive or delete it.
3. Create a new credential with the corrected value.

Step 1 comes first because an archived `wag` credential has no value for `scope`, `aud_tenant` or `issuer`.